An analyst at a gaming company had Claude build a quick chart of player activity and spotted a dip that deserved a proper investigation. His team does that work in Mixpanel, and he did not want to start over. Claude Dashboards, Anthropic's beta tool for building dashboards from company data, is meant to work alongside BI (business intelligence) and analytics tools. When a question needs deeper analysis, he can send the dashboard from Claude straight to Amplitude, Grafana, Hex, Mixpanel, Omni, Perplexity, PostHog, or Sigma and continue the analysis there. A colleague in finance who works in Tableau could not do the same at launch: as of the October 8, 2026 announcement, Tableau was listed as coming soon, along with Databricks Genie, Looker, and monday.com.